**Worked example: reading a request against the Vani by Zoho tool list**

The Claude marketplace listing for Vani by Zoho says that connecting Vani to Claude lets a user build a workspace by describing it: "Say what you need and your Space takes shape - diagrams, shapes, text, connectors, Kanban boards, and more - without leaving the chat." A Space, in this wording, is the Vani workspace that receives the content.

Suppose a user who has connected Vani types this into the chat:

"I am planning a product launch. I need a flowchart of the approval steps, a mind map of campaign ideas, a Kanban board for the tasks, a table of dates, a picture and an audio clip."

Each item in the request shares a word with one of the plugin's listed tool names.

1. The flowchart matches `createFlowchart`.
2. The mind map matches `createMindmap`.
3. The Kanban board matches `createKanban`.
4. The table matches `createTable`.
5. The picture matches `createPicture`.
6. The audio clip matches `createAudio`.

The matching here is by name only. The first four tools belong with the plugin's visual and structured content tools, a group that also holds `createStack`, `createConnection`, `applyTextStyle` and `batchUpdateData`. The last two belong with its file and media tools, where the third member is `createFile`.